Imagine an application that traces both its Messages API requests and its Managed Agents sessions with OpenTelemetry, a vendor-neutral tracing standard, on the Claude API. Its owners want a cloud platform where the same two APIs are traceable on all models. Two platforms list API support identical to the Claude API's: Claude Platform on AWS and Claude Models on Google Cloud (Anthropic managed). The remaining cloud platforms for Claude list OpenTelemetry for the Messages API only.